`server-card/check` in the MCP Inspector CLI treats a `400`, `404`, `405`, `406` or `410` response as meaning that no Server Card (the JSON description of a remote MCP server) is offered, and it skips the remaining checks. Skipped checks aren't failures, so that run exits `0`. In CI, a missing card or a mistyped URL therefore passes unless the job also checks the report.

```bash
mcp-inspector --cli --method server-card/check https://example.com/mcp/server-card --format json
```